**Troubleshooting: setting up outcomes in Claude Managed Agents**

An outcome is a task and rubric attached to a Managed Agents session (beta), which the harness then works toward through grading and revision. These entries cover common setup problems.

**"I can't find the outcome parameter on `sessions.create()`."**
None exists. An outcome is an event of type `user.define_outcome`. Create an ordinary session and send the event to it, or seed the session by passing that single event in its `initial_events` array, which merges both calls into one round trip.

**"Session creation returns a 400 after I added `initial_events`."**
Check two things. Count the `user.define_outcome` entries in the array, since more than one is rejected. Then confirm that the entry has a `rubric`. Either fault fails the whole create, not just the offending event.

**"My outcome says 'fixes the reported bug', but where does the bug report go?"**
Normally an outcome is not paired with a `user.message`. A generally worded outcome is the one exception, because it needs the report to mean anything. Put both events in the same `initial_events` array, ordered with the `user.message` containing the report first and the `user.define_outcome` second.

**"Do I need another beta header?"**
No. Calls under `client.beta.sessions.*` get `managed-agents-2026-04-01` from the SDK automatically, and outcomes require nothing additional.

**"Where do I get the outcome's ID?"**
The client does not choose it. Read the session's event stream: your `user.define_outcome` event is echoed there with a server-assigned `outcome_id`, along with `processed_at`.